To detect missing pictures, a museum's audio-guide backend compares tool output against a sentence someone copied from a log months ago. When the sentence matches, it shows a placeholder; otherwise it tries to decode an exhibit photo.

Matching on wording is fragile. The backend gets photos through the MCP connector (beta, header `mcp-client-2026-11-21`), which lets the Messages API call remote Model Context Protocol (MCP) servers. When the API leaves an image out, the developer and Claude both receive a `text` block in its place, and the response carries on. That block says an image was left out, but its phrasing can change. Branch on `type`, as in this Python for a `claude-opus-5-6` response:

```python
result = next(block for block in response.content if block.type == "mcp_tool_result")
images = [block for block in result.content if block.type == "image"]
```

An empty `images` list tells the guide to show its placeholder.